After each crossword-clue batch, a puzzle publisher's script multiplies all tokens by one rate, and the total never looks right. The batches ran on Claude Fable 5.1 with a large style guide reused in every prompt.

One rate cannot work, because prompt caching (storing a repeated prompt opening for reuse) prices tokens by kind. The script should take the counts from each response's `usage` fields and price them separately. Claude Fable 5.1 launched at these prices per million tokens:

| Token kind | USD |
| --- | --- |
| Input | $10 |
| 5-minute cache write | $12.50 |
| 1-hour cache write | $20 |
| Cache read | $0.25 |
| Output | $50 |

At those launch rates, a 100,000-token style guide cost $1.25 to write to the 5-minute cache, $2.00 to write to the 1-hour cache, and $0.025 to read. The read price differs by model, so another model needs its own row of rates.